**I asked Claude for a carousel, a thread, five emails, podcast notes and an infographic outline, and it's taking much longer than my usual chats. Is something broken?**

A longer wait is expected for this kind of request. On Claude.ai, a task that produces several files, like a multi-channel content package, may take more time than usual. The reason is that Claude creates each deliverable individually, so your carousel, thread, email sequence, talking points and outline are each built as their own piece. Allow a few minutes for the complete package to arrive.